A form asks the developer of an aquarium's exhibit Q&A kiosk for the address that issues the kiosk's Idira tokens, and the only facts on hand are the tenant subdomain and the trust domain name.

Those two values, plus a Secrets Manager access token in `TOKEN`, are enough. Claude Workload Identity Federation needs the issuer URL of the Idira Secure Workload Access (SWA) trust domain, and the Secrets Manager API returns the trust domain's details. Here `acme` stands for the tenant subdomain and `prod.example.com` for the trust domain name:

```bash
curl -sS "https://acme.secretsmgr.cyberark.cloud/api/swa/trust-domains/prod.example.com" \
  -H "Authorization: Token token=\"$TOKEN\"" \
  -H "Accept: application/x.secretsmgr.v2+json"
```

The response includes `jwt.discovery_endpoints.oidc_discovery_url`. That value is not yet the issuer URL. Removing `/.well-known/openid-configuration` from its end leaves the issuer URL to register on Claude Platform.